**I'm scripting a check for finished runs of the clinical-trial-protocol skill. What should `intervention_metadata.json` look like at the end?**

When its final step finishes, the clinical-trial-protocol skill in Anthropic's anthropics/healthcare repository keeps the existing fields in `waypoints/intervention_metadata.json` and records six completed steps, a status and the path of the final protocol:

```json
{
  ...existing fields...,
  "completed_steps": [
    "00-initialize-intervention",
    "01-research-protocols",
    "02-protocol-foundation",
    "03-protocol-intervention",
    "04-protocol-operations",
    "05-concatenate-protocol"
  ],
  "protocol_status": "complete",
  "final_protocol_file": "waypoints/protocol_complete.md"
}
```

A script can look for `05-concatenate-protocol` in `completed_steps` and for `protocol_status` set to "complete". Note that `final_protocol_file` here includes the `waypoints/` prefix, whereas the same field in `waypoints/02_protocol_metadata.json` is just "protocol_complete.md".